**I keep seeing Gamma called an AI tool for decks, but I'm new to this. What do I actually do with it, and what does it do for me?**

You describe what you want to communicate, and Gamma produces the content. Its Claude Marketplace listing calls Gamma an AI content creation platform for visual communication at scale, and it credits the work to Gamma's proprietary AI storytelling engine. The listing says that engine creates content that "looks professionally designed, on brand, and ready to share." Your part, in that account, is the description of the message. Those three qualities of the result are claims made in the listing.